A team's background agent localizes a mobile game's text files using Claude Fable 5.1, and it keeps handing control back mid-job. Their system prompt is already crowded, so they want to know how much to add.

Anthropic offers two system prompt additions that together reduce early turn endings. The first is an autonomy block, which tells the model not to ask about work already requested and to perform the next steps it has stated. It begins:

```text
You are operating autonomously. The user is not watching in real time and cannot answer questions mid-task, so asking 'Want me to…?' or 'Shall I…?' will block the work.
```

The second, headed "Delivering work", makes the user's request the scope of the deliverable. The recommendation is to apply both. If the game team truly has to limit prompt length, they should include only the autonomy block, since it retains most of the effect by itself.